**The host that both Claude Code sign-in types share**

A team whose developers all sign in to Claude Code with claude.ai accounts still has to allow the host used for Anthropic Console authentication. The reason is that exchanging, refreshing, and revoking OAuth tokens for a claude.ai account happens on that same host, `platform.claude.com`. Console sign-ins need it for authentication and claude.ai sign-ins need it for their tokens, so an allowlist covering only `claude.ai` is incomplete.